Priya, a backend developer, asked Claude Code to refactor a payment module ten minutes ago. She wants some sign of how much work has happened so far without interrupting the turn.

Claude Code shows this on the line beside its spinner. While Claude works in the main conversation, that line can end with an elapsed time and a token count:

```text
Deciphering… (10m 27s · ↓ 5.5k tokens)
```

The token figure is live and approximate. It measures the output that the current turn has produced up to this moment, about 5.5k tokens in this example after 10 minutes and 27 seconds. The arrow next to the number points down while output is arriving or tools are running. Priya only has to watch that line, and she should read the number as an approximation.